**Message text disappeared from our traces after a commit that only added `open_telemetry={"tracer_provider": provider}`. The env var is still set. What happened?**

That commit took the environment out of the picture. The Anthropic SDK never combines OpenTelemetry settings from code with those from environment variables. As soon as the client receives `open_telemetry`, any nested key you omit falls back to its default. So `Anthropic(open_telemetry={"tracer_provider": provider})` in Python runs in `metadata_only`, the default content mode that excludes prompts and responses, even with `ANTHROPIC_OPEN_TELEMETRY_TRACES_CONTENT_MODE=content` exported. State the mode in the same dict:

```python
client = Anthropic(
    open_telemetry={
        "tracer_provider": provider,
        "traces": {"content_mode": "content"},
    }
)
```

Do the same for any other tracing setting you previously took from the environment, such as the per-span content limit.